Permission modes in the Claude app for iOS and Android depend on the kind of Claude Code session. Cloud sessions, which run on cloud infrastructure that is Anthropic-managed by default, offer Accept edits, Plan, and Auto. Remote Control sessions, which run on your own computer while you drive them from the phone, offer Manual, Accept edits, Plan, and Auto. Bypass permissions can't be selected from the app for either kind. Auto has its own conditions for when it is available.